**Troubleshooting data access in the Cowork financial services plugins**

These entries apply to Anthropic's open-source financial services plugins in Cowork, a mode of the Claude Desktop app. An MCP (Model Context Protocol) connector is the link between Claude and an outside data provider.

**I installed an add-on but have no data connectors.**
Check whether the financial analysis plugin is installed. It is the core of the set and holds all the shared MCP connectors, and the investment banking, equity research, and private equity add-ons use them. The intended sequence is core first, followed by the add-ons that your workflow needs. The core is also the plugin that builds comparable company analyses, DCF (discounted cash flow) models, LBO (leveraged buyout) models, and 3-statement financials.

**The core is installed, but I cannot reach a provider's data.**
Having the connector does not guarantee access. A provider may require a separate subscription or API key. Contact that data provider for details.

**I want to know whether my provider is covered.**
The core plugin includes connectors for providers including these:

- Aiera
- Chronograph
- Daloopa
- Egnyte
- FactSet
- LSEG
- Moody's
- Morningstar
- MT Newswires
- PitchBook
- S&P Global

**My firm uses a different provider.**
You can swap an MCP connector or add one that points at your own provider by editing the plugin files directly. The plugins are file-based Markdown and JSON, so customizing them requires no code or infrastructure. They are meant as starting points, and the same kind of edit lets you adjust workflow instructions or add your firm's terminology, processes, and formatting standards to skill files.